During code review of a crossword-hint app, one teammate leaves a comment based on a guess. The change lets the app tighten Claude's hint rules partway through a puzzle, and he writes that anything altering instructions mid-chat is surely excluded from zero data retention (ZDR).

The guess is wrong. The change uses a mid-conversation system message, a message with `role` `"system"` appended to `messages` instead of an edit to the top-level `system` field. For `/v1/messages` requests with `role: "system"` messages, the zero data retention status is eligible. Adding such a message does not by itself rule out ZDR.

The status carries one qualifier that the corrected comment should keep: restrictions apply to Covered Models. An accurate replacement reads, "`/v1/messages` with `role: "system"` messages: ZDR eligible, restrictions apply to Covered Models."